The DMCA takedown skill in the ip-legal plugin of Anthropic's claude-for-legal repository follows `## Decision posture on subjective legal calls`, a heading in the user's practice profile, which is the configuration file written by the plugin's cold-start interview. The skill tells Claude not to decide silently when it is uncertain whether a use is fair, whether the user's side is the rights holder, whether the work actually belongs to that side, or whether fair use defeats a claim received. Claude is to surface the factors and flag the question for attorney review.